URL source blocks were added to Claude's Messages API on February 27, 2025, for two kinds of content: images and PDFs. With them, a developer could reference an image or a PDF directly through a URL. Before the addition, that content had to be base64-encoded in order to be included in a request.